Not every Claude API application needs to pick the exact block where its cached prompt prefix stops. If caching through the last cacheable block is what you want, the API can position the breakpoint there for you. Pass `cache_control`, with a value such as `{"type": "ephemeral"}`, as a top-level parameter of `messages.create()`. Marking individual content blocks by hand remains the route for cases that call for precise control over placement.